**Should I add a column to our events table recording the leaf version of each transparency log entry?**

You can skip that column. In the Access Transparency transparency log (beta), each event becomes a leaf, and the leaf version is the first byte of the leaf entry. It identifies the set of fields that the leaf commits to. One log may contain leaves of several versions. A verifier copes by rebuilding the candidate entries for an event and accepting the event when its inclusion proof matches one of them.

The thing to manage is your verifier release. You need an `axt-verify` release able to rebuild the newest version your log writes; a release that can't will fail every event carrying that version with exit status `1`.